**The issuer URL shared by SPIRE and Anthropic**

The issuer URL connects a SPIRE deployment to Workload Identity Federation for the Claude API. It is the public URL of the SPIRE OIDC Discovery Provider. SPIRE Server's `jwt_issuer` holds it and writes it into `iss` on each JWT-SVID (signed workload JWT) it issues. Its hostname is listed in the provider's `domains`, and the URL itself is registered with Anthropic as the federation issuer.

```text
# server.conf, inside server { }
jwt_issuer = "https://oidc-discovery.prod.example.com"

# oidc-discovery-provider.conf
domains = ["oidc-discovery.prod.example.com"]
```